Retraining a demand model for a grocery chain takes ninety minutes, and the analytics assistant that launches it cannot afford to throw the run away because of a five-minute network outage.

The assistant uses async tools on the Claude Messages API: the slow call runs in the background while a hand-written loop talks to the API. In Anthropic's Python tutorial for that loop, the client is `anthropic.Anthropic(max_retries=10)`, and those retries usually take under a minute. Once the last one fails, or the SDK doesn't retry the error, the loop ends and its cleanup stops the running work.

Work that must survive longer needs handling in the application itself. The grocery chain's loop catches overload and connection errors, then sends the request again while calls are running. It puts a delay between attempts and a limit on them. Past the limit, the loop ends and cleanup stops the work.